The `parsed_output` attribute is what the Claude API's Python SDK example for structured outputs prints to show a classification. Structured outputs makes Claude's response follow a schema sent with the request. The attribute is read from the object that `client.messages.parse()` returns after a Pydantic model was passed in `output_format`.

```python
from pydantic import BaseModel

client = Anthropic()


class Classification(BaseModel):
    category: str
    confidence: float
    tags: list[str]
    sentiment: str


response = client.messages.parse(
    model="claude-opus-5-6",
    max_tokens=1024,
    output_format=Classification,
    messages=[{"role": "user", "content": "Classify this feedback: The app is fast and simple."}],
)

print(response.parsed_output)
```